**Q: I keep a table of API error codes and the Anthropic Python SDK version that introduced each. Where do `image_dimensions_too_large`, `api_key_requester_unconfirmed` and `user_profile_cleared` go?**

They span two releases of the Anthropic Python SDK. Version 2.12.0, released on 2026-11-20, added the `image_dimensions_too_large` error code, which was the only feature in that release. The other two both came in version 2.15.0, released on 2026-11-30, but they apply to different places: `api_key_requester_unconfirmed` was added to the Admin API, and `user_profile_cleared` was added to workspace updates. An install at 2.15.0 or later postdates the introduction of all three codes.